The `tool_result` block is the only place in a Claude API conversation for a file or stored memory that the user wouldn't expect Claude to trust. The rule covers the very first version of that content as well as later updates. The other two locations have their own conditions. A system message may carry a file only when the developer alone controls it, and a user message may carry a file that the user expects Claude to follow.